# Style notes for skill and command files in an enterprise plugin

Markdown alone can change how the Plugins API classifies a plugin version. The API, available only to Claude Enterprise organizations without HIPAA readiness enabled, reports a `reach` value for each version. `remote` covers an MCP server, a CLI, or an equivalent, whatever else is present. `privileged` covers other versions that meet a privileged condition or where the server could not rule one out. `contained` is neither. These notes address the two conditions that live inside Markdown files.

**Frontmatter: `allowed-tools`.** This key pre-approves tools. If any Markdown file carries it, whether a skill, a command, or another document, a non-`remote` version is `privileged`. There are two exceptions: an empty value, and a value drawn solely from `AskUserQuestion`, `TodoWrite`, and `ToolSearch`. Adding any other tool to that list ends the exception.

**Body text: shell commands.** A skill or command that has shell-command syntax beneath its frontmatter also makes a non-`remote` version `privileged`. Claude Code can execute that command before passing the text to Claude, and it executes where the member's session runs, which may be the member's own computer.

**Arguments and options.** The literal file is not the only thing judged. Text that becomes a shell command once an argument or a plugin option is applied counts as well.

**Clean Markdown is not sufficient.** Hooks, monitors, LSP servers, workflows, and app settings are separate privileged conditions.

**Old releases are a weak precedent.** If last year's version shows `contained`, a similar upload may not. The server normally settles `reach` at storage time under the rules of that time, so an older version's value can fall short of its true reach. Review the files themselves before copying a pattern from one.